**Tracing a sign-in's ID token back to its request, issuer, and app**

To tie an ID token to the authorization request that started a sign-in with Claude (in beta), an app looks for the random value it sent, which comes back as `nonce` and is absent if nothing was sent. The app's own client ID appears as `aud`. The issuer, `https://identity.anthropic.com/users`, appears as `iss`. For the moment the person last authenticated to Claude, the claim to read is `auth_time`.